**Our firm already pays for Paxton. My understanding is that hooking it up to Claude doesn't add another MCP charge. Is that correct?**

That's correct. According to Paxton's listing for Paxton Legal Research on the Claude marketplace, MCP, the protocol behind the connector, is included for existing Paxton customers without a separate MCP fee. To get going, you connect Paxton Legal Research and sign in with your Paxton account. The connection then uses the account and organization access that you already have with Paxton. One possible extra step sits on the Claude side: a Claude workspace administrator may need to enable the connector.